Binder Gauntlet, the miniprotein binder design skill in the `anthropics/life-sciences` marketplace, marks three inputs as required. The first is the target domain's sequence and boundaries, given as a UniProt accession, a residue range and a FASTA file. The second is a set of experimental structures that contain the domain, as mmCIF or PDB files from the Protein Data Bank. The third is `TOOLS.md`, a one-page Markdown file stating where the GPU work runs and how each installed tool is called.